`vault_ids: []` is how the `Weekly field digest` deployment lists its vaults in the Field monitor quickstart for Claude Managed Agents. The key is present, but the list contains no vault IDs:

```yaml
environment_id: "./environment.yaml"
vault_ids: []
```

This holds even though the agent that the deployment runs declares an MCP server named `notion` at `https://mcp.notion.com/mcp` and is instructed to write its digest to Notion.